A Java team at a car-sharing company is building an internal admin page with three panels: workspace membership, current rate limits, and last month's spending on Claude. They hope to write all three with one client library.

Two of the three fit. The Admin API support added on August 26, 2026 to the `ant` CLI and the Python, TypeScript, C#, Go, Java, PHP, and Ruby SDKs, under `client.beta.organization`, covered organization info, members, invites, workspaces and workspace members, API keys, rate limits, service accounts, workload identity federation issuers and rules, and customer-managed encryption keys. The membership and rate-limit panels can use the Java SDK.

The spending panel cannot rely on that release. Usage and cost reports remained curl-only, as did the Claude Enterprise user-management and analytics endpoints, so that panel needs direct HTTP requests.